**Q: Can Claude Sonnet 4.6 advise Claude Opus 4.6? Same version number, so I figured it's fine.**

It can't. In the Claude API's advisor tool (beta), the executor runs the task and the advisor guides it, and a `claude-opus-4-6` executor rejects Claude Sonnet 4.6 as its advisor with a `400 invalid_request_error`.

Claude Opus 4.6 still has a long list, 16 advisors in all. It accepts Claude Mythos 5.2, 5.1 and 5, and Claude Fable 5.2, 5.1 and 5. From the Opus line it takes 5.6, 5.5, 5, 4.8, 4.7 and 4.6. If you want a Sonnet advisor, use Claude Sonnet 5.6, 5.5 or 5. Claude Haiku 5.5 completes the list.